A developer on a ski-resort concierge app is moving Claude Platform definitions into files and has drafted a central index that labels each file by type and lists which files depend on which. She also wants the whole set applied from the build pipeline.

The `ant apply` command of the Anthropic CLI already has conventions for this, and she should learn them before inventing her own. Each resource kind, such as an agent, an environment or a skill, has its own file layout, so her files need to follow the layout for their kind. The command infers a file's kind. Files can also refer to one another by path, which is how links between them are expressed.

For the pipeline, `ant apply` has a setup for CI (continuous integration), so the same files and the same command can be used there.